`/comment-inbox` is a command in the Windsor.ai for Local Business plugin for Claude. It gathers comments on Instagram, TikTok, YouTube, Facebook Pages and LinkedIn Pages, plus Threads replies, that have no answer from the account. The command drafts replies for them. Posting or hiding takes place after the user approves.